**Code reading: the JavaScript in the `/build-dashboard` base template**

Dashboards made by the build-dashboard skill in Anthropic's Data Analyst plugin start from one base HTML template. Its head loads two libraries from cdn.jsdelivr.net, `chart.js@4.5.1` and `chartjs-adapter-date-fns@3.0.0`. Each script tag has a sha384 `integrity` hash and the attribute `crossorigin="anonymous"`. In the body, a `dashboard-container` wraps a header with the title and filters, the sections `kpi-row`, `chart-row` and `table-section`, and a footer that reads "Data as of:".

A script at the end of the body holds the data and the logic:

```javascript
const DATA = [];

class Dashboard {
    constructor(data) {
        this.rawData = data;
        this.filteredData = data;
        this.charts = {};
        this.init();
    }

    init() {
        this.setupFilters();
        this.renderKPIs();
        this.renderCharts();
        this.renderTable();
    }

    applyFilters() {
        // Filter logic
        this.filteredData = this.rawData.filter(row => {
            // Apply each active filter
            return true; // placeholder
        });
        this.renderKPIs();
        this.updateCharts();
        this.renderTable();
    }

    // ... methods for each section
}

const dashboard = new Dashboard(DATA);
```

The `DATA` array reflects the skill's rule that all data is embedded in the HTML as JavaScript variables, with no external data fetches. The class receives that array and keeps three properties: `rawData`, `filteredData` and `charts`.

The two methods differ in how they treat charts. `init()` sets up the filters and calls `renderCharts()`, whereas `applyFilters()` rebuilds `filteredData` from `rawData` and calls `updateCharts()`. Both call `renderKPIs()` and `renderTable()`. This matches the behavior the skill specifies, in which filter dropdowns update all charts and tables simultaneously. It also calls for sortable table columns, hover tooltips on charts, and number formatting for commas, currency and percentages.